A furniture maker checks how late she is on supplier bills and sees an overdue total below zero. She also wants to look up one of her customers by name.

The Intuit QuickBooks notes in Anthropic's small-business plugin explain the negative figure. `qbo_accounting_get_ap_aging_summary`, the summary report for accounts payable aging, nets vendor credits into its buckets and reports negative overdue totals with any books. The notes say to read `qbo_accounting_get_ap_aging_detail` instead, leave `transaction_type` unset, and bucket the rows. The plugin records this as Trap 6 in `quickbooks-report-traps.md`.

Her customer lookup has a simpler snag. The tool is `qbo_contact_search_customer`, and its parameter is `customer_name`. The name one might guess, `query`, is the wrong shape for this call.